**Q: I'm new to the Anthropic API, and my app sends the same long manual with every single call. Is there a way around that, and does it actually save much?**

The feature for this is prompt caching. It lets developers store context that is accessed often, such as large documents, instructions or examples, and reuse it between calls to the Anthropic API. Claude then keeps knowledge of that material without the same information being sent again in each request. As for savings, Anthropic stated in its March 13, 2025 announcement of token-saving updates for Claude 3.7 Sonnet that prompt caching reduces costs by up to 90% and latency by up to 85% for long prompts. Both figures are upper bounds, and Anthropic gave them for long prompts specifically.